Four properties can be set on any tool definition in the Claude Messages API: `strict`, `defer_loading`, `allowed_callers` and `cache_control`. They remain valid when the tool is one that Anthropic runs server-side to fetch strategic guidance from a stronger model mid-generation. That tool is the advisor tool, declared with type `advisor_20260301` and enabled by the beta header `advisor-tool-2026-03-01`.